Tool results and typed replies both travel as user messages, so the builder of a classroom-scheduling agent treats them alike when estimating cache behavior. The agent runs on Claude Haiku 4.5 with thinking on, calls calendar tools, and sometimes stops to ask the registrar a question.

Claude Haiku 4.5 handles the two kinds differently. While the agent sends back tool results, the turn is still in progress, so its thinking blocks, the reasoning written before each step, stay in the context and are billed as input. When the registrar answers in text, that user message isn't a tool result. It removes the earlier blocks, and the prompt cache misses from the first of them.

The estimate should therefore expect a miss in the messages after a typed reply that follows thinking. On platforms that still serve them, Claude Sonnet 4.5, Claude Opus 4.1, Claude Opus 4 and Claude Sonnet 4 make the same distinction by default.